**I searched the profile JSON for a "zdr" key and found nothing**

*Newcomer:* An end customer of ours applied to Anthropic for zero data retention (ZDR) and says it was approved. I retrieved their user profile from the Claude API, but all I see under `programs` is `efs`. Wrong place?

*Expert:* That's the right place. ZDR approval appears as the data retention exemption, a feature nested under the `efs` program. For an approved end customer, the retrieved profile contains:

```json
{
  "programs": {
    "efs": {
      "features": {
        "data_retention_exemption": {
          "status": "active"
        }
      }
    }
  }
}
```

Follow `programs`, then `efs`, `features`, `data_retention_exemption` and `status`. Only `active` lets you move the end customer to your workspace with ZDR. End customers fill in the Enterprise Frontier Safeguards application even when they need only ZDR.